A scholarship foundation's developer believes the payout agent is airtight. Every payment needs a committee approval in the foundation's database, and every recipient must be on a list the foundation keeps.

Those checks do hold, but a gap remains. The agent uses async tools on the Claude Messages API, where a slow call gets a `tool_result` with `status: "running"` and its real result comes later. Tool output can't get past checks in the application's own code, yet it can change which approved step or listed value Claude uses, and when. Planted text in an applicant's email might steer Claude toward a different approved payment, or toward sending one at another time.

Three practices lower this risk without removing it: treating all tool output as untrusted, saying where third-party text came from, and escaping its angle brackets, except in text that Claude must see exactly.